A failed model call doesn't necessarily end a turn on a self-hosted Claude Managed Agents server, because a retry by the server can carry the turn to completion. A client that quits at the first error can miss that reply. Print the problem and go on iterating, as in this Python SDK fragment over an open session event stream:

```python
for event in stream:
    if event.type == "session.error":
        print(event.error.message if event.error else "unknown")
```

The fallback text covers a missing `event.error` on the `session.error` event.